# From a git push to an access token: tracing one GitHub Actions run

A developer pushes to `main`, and a workflow starts. This passage follows how resources declared with the Anthropic Terraform provider let that run reach the Claude API with no stored credential.

The run holds an OIDC token from GitHub, a set of signed claims about the run. An `anthropic_federation_issuer` with `issuer_url = "https://token.actions.githubusercontent.com"` represents GitHub's OIDC issuer, whose signing keys come from OIDC discovery. A rule then tests the claims:

```hcl
resource "anthropic_federation_rule" "deploy" {
  name      = "research-deploy"
  issuer_id = anthropic_federation_issuer.github.id
  match = {
    claims = {
      repository_id       = var.github_repository_id
      repository_owner_id = var.github_repository_owner_id
      ref                 = "refs/heads/main"
      event_name          = "push"
    }
  }
  oauth_scope = "workspace:developer"
  target = {
    service_account = { service_account_id = anthropic_service_account.ci.id }
  }
  workspace_id = anthropic_workspace.research.id
}
```

The token's subject is absent from `match` on purpose, since GitHub Actions doesn't write it in one consistent format. The two ID variables are strings of digits; `gh api repos/example-org/research-agents --jq '.id, .owner.id'`, run with your repository's full name, prints the repository ID and then the owner ID.

When the rule applies, the run swaps its OIDC token for a short-lived access token acting as the `anthropic_service_account` in the `anthropic_workspace`. The account belongs there through an `anthropic_workspace_service_account` that sets `workspace_id`, `service_account_id`, and `workspace_role = "workspace_developer"`.

The account grants nothing just by existing. Its abilities come from memberships and from rules that target it, and the token receives only what `oauth_scope` and the account's `organization_role` both permit. With `workspace:developer`, the run manages resources inside the workspace and can't manage organization resources, including this rule.